**Surely Claude Fable 5.2 is rated slower than Opus 5.6, being the heavy reasoning model?**

They share a rating. Comparative latency is Moderate for both Claude Fable 5.2 and Claude Opus 5.6. Claude Sonnet 5.6 is rated Fast, and Claude Haiku 5.5 is rated Fastest.

These labels compare models within the current lineup and don't promise a response time. The latency that you actually see depends on three things: the length of the prompt, the length of the output, and the thinking effort. That last factor is worth checking in a side-by-side test, since on the Claude API the effort parameter defaults to `high` on Fable 5.2 and to `medium` on Opus 5.6.